**Encoding prefixes for `@file` references: `@file://` and `@data://`**

`@file://` makes Anthropic's `ant` CLI, which calls the Claude API from a shell, inline a file as text, and `@data://` makes it inline the file as base64. Both are variants of the `@file` reference, a string starting with `@` in a stdin body or structured flag value that `ant` replaces with a file's contents. Neither prefix is needed in the ordinary case: with a bare reference like the one below, a binary file is base64-encoded automatically.

```yaml
data: "@./scan.pdf"
```

The prefixes exist to force one encoding explicitly.